The hiring-screener skill in Anthropic's small-business plugin tells Claude to find and quote, for each rubric criterion (a requirement from the job post), the application line that speaks to it. The owner sees every candidate's per-criterion score with its quote, as in the skill's example:

```
Criterion: Commercial rooftop unit experience (weight 35)
Score: 3
Evidence: "Serviced 40+ rooftop package units across 6 retail sites,
          Carrier and Trane, 2021-2025" — Candidate 7, current role
```

The skill says an unquoted score "is an impression, not a screen." Quotes let the owner disagree specifically, make the process explainable to candidates, and keep the ranking honest.